When a Claude Code cloud session has a single repository, it begins inside the clone of that repository and therefore picks up settings committed there. This holds for cloud sessions outside a project's threads. Keep it in mind before committing shared team configuration, because those sessions are among the readers of the repository's `.claude/settings.json`.